**Why did Jaclyn Rice Nelson start Tribe AI in the first place?**

She said in Anthropic's case study that she saw AI would be the future of every business, and also saw how hard such new and dynamic technologies could be to adopt. Tribe AI was her attempt to fill the gap between the AI technology coming out of companies like Anthropic and enterprises' ability to get value from it, beyond simply using it. Nelson, Tribe's co-founder and CEO, puts one question to customers: "if you were to rebuild your company today with all of the capabilities of AI, would you operate the way you operate today?" According to her, the answer is always no.